`/config` is a Claude Code command, and when you run it in your browser at claude.ai/code, it opens **Settings > Code**. Changing a setting for the cloud session itself is done another way: set an environment variable on the cloud environment, or commit the key to `.claude/settings.json` if the session is one that reads that file from your repository.